What a Claude Cowork user on Claude Enterprise can do with connectors, the links to tools like Google Workspace and M365, depends on their role. On a built-in role, they see all connectors enabled org-wide, within the organization's tool policies for each one. On a custom role, control is per group. Members who must confirm each call are at "Needs approval", the starting point for a role created now. Custom roles that already existed were given "Always allow" for every connector and keep it until narrowed, so admins should review the Connectors tab of each role.